# Questions and answers: where Claude Code sends its requests

**Which variable sends Anthropic API traffic through a proxy?**
`ANTHROPIC_BASE_URL` overrides the API endpoint so that requests pass through a proxy or gateway.

**Does that override cost any feature?**
Remote Control is disabled whenever the variable names a host other than `api.anthropic.com`. It is also disabled on Amazon Bedrock, Google Cloud's Agent Platform, and Microsoft Foundry.

**What is the default endpoint for Claude Platform on AWS, and how is it changed?**
The default is `https://aws-external-anthropic.{region}.api.aws`. To fill in the region, Claude Code applies the precedence that it follows on Amazon Bedrock. Set `ANTHROPIC_AWS_BASE_URL` to replace the URL for a custom region or an LLM gateway.

**Is there an equivalent for Amazon Bedrock?**
There are two. `ANTHROPIC_BEDROCK_BASE_URL` replaces the Amazon Bedrock endpoint URL, which is useful for custom Bedrock endpoints and for LLM gateways. `ANTHROPIC_BEDROCK_MANTLE_BASE_URL` replaces the URL of the Amazon Bedrock Mantle endpoint.

**Can Claude Code on Bedrock try a different cross-region inference profile prefix?**
Yes, from v2.1.224 onward. `ANTHROPIC_BEDROCK_REGION_PREFIX` takes `us`, `eu`, `apac`, `jp`, `au`, or `global`, and Claude Code tries that prefix first instead of the one it derives from the AWS region:

```bash
export ANTHROPIC_BEDROCK_REGION_PREFIX="jp"
claude
```

**Why did the prefix have no effect?**
Two conditions are worth checking. AWS GovCloud regions ignore the variable, and Claude Code versions earlier than v2.1.224 don't meet its requirement. A shell variable changed after launch also waits until the next time you start `claude`.